**Hi all, new to this. Our servers can't reach the internet directly, only via a corporate forward proxy. Will a Claude Enterprise MCP tunnel work, and what do I tell the network folks?**

It will. The tunnel stack supports a forward proxy, and only the stack's connections to Anthropic go through it. Whatever proxy you run, make two requests. First, have the team allow those connections to Anthropic: `elm.relay.anthropic.com` and `maple.relay.anthropic.com` for the tunnel client, and `api.anthropic.com` for the setup component. Second, ask that the tunnel client's connections have no time limit and no size limit, since any calls on a connection end when it closes. A proxy that intercepts TLS needs additional settings.